**Two small things I keep wishing for in Claude Code: Remote Control connecting without me asking each time, and some kind of ding or popup when a task is done. Are there settings for these?**

There is one for each. `remoteControlAtStartup` connects Remote Control automatically when a session starts. `preferredNotifChannel` lets you choose between a terminal bell and a desktop notification for task completion.

Both keys are accepted in any Claude Code settings file. That covers user settings in `~/.claude/settings.json`, project settings in `.claude/settings.json`, local settings in `.claude/settings.local.json`, and the managed settings an organization deploys.